A library-catalog vendor deploys self-hosted Claude Managed Agents with the server Helm chart and stores agent secrets in HashiCorp Vault. The server logs in through AppRole, which pairs a role ID with a secret ID read from a file. The developer's problem is getting that file into the server's pods.

The chart mounts it from a Secret. First, he puts the secret ID in a Secret in the server's namespace and names that Secret in the chart's `server.extensionFiles.secretName`. Each key of the Secret appears as a file under `/run/cma-server/extension-files/`. Second, he sets `approle.secret_id_file` to the resulting path. For a key named `secret-id`, the server's settings read:

```yaml
secret_store:
  type: hashicorp_vault
  address: https://vault.internal:8200
  prefix: cma-server/prod/
  approle:
    role_id: <role-id>
    secret_id_file: /run/cma-server/extension-files/secret-id
```

A different key name yields a file of that name in the same directory.